**Q: How do I declare browser use in a Claude API request, and can I disable some of its tools?**

Declare it with the type alone:

```json
{
  "tools": [{ "type": "browser_toolset_20260801" }]
}
```

Entries such as web search or bash carry a `name`, but the browser use toolset takes none, just like the computer use toolset `computer_toolset_20260801`. That single entry gives Claude a set of member tools for working in a browser that your application controls, including `read_page`, `find`, `form_input` and `get_page_text`. To disable some of them, use the entry's `configs` field, which turns individual member tools off.